Long conversations in Claude Desktop on third-party (3P) may be compacted although the provider would accept far bigger requests. The session follows the context window it assumes for the model, not the provider's actual limit. So when sessions assume 200K tokens and the deployment takes 1M-token requests for that model, the assumption needs changing. The fix is to declare the larger window on that model's entry in `inferenceModels`, the list of models the picker offers, provided the model really accepts requests of that size.